The J.P. Morgan Asset Management (55ip) connector for Claude provides four tools, as shown on its marketplace listing:

```
generate_proposal
generate_proposal_pdf
get_proposal_results
get_proposal_status
```

Each name contains the word "proposal", matching the connector's purpose of producing personalized Tax Transition Proposals for moving a client portfolio to a new investment strategy. The connector generates proposals only, creates no transactions, and is available to existing 55ip clients only.